A mechanical engineer at a pump housing shop has just linked her CAD system to Claude and wants to try many versions of a bracket. She wonders what stops the tool from filling her document store with thousands of near-identical parts.

If she uses the design-space-explore skill in Anthropic's Claude for Manufacturing plugin, the safeguard is a question. The skill, which generates CAD variants by changing a model's parameters, tells Claude to confirm the plan with the engineer before generating anything. Its reasoning is that a live CAD connection makes 3,000 low-value variants exactly as easily as 30 good ones. A file export has a natural ceiling, but a live connection has none, so asking first is the only check. She will see the plan and be asked to confirm it before any variant is created.